Mr. Okafor teaches secondary school history and wants a visual timeline of a unit for his class. He has no coding background and assumes building one would take technical skill.

What he needs from Claude is an artifact, which Kevin Martin's article "How the Claude Code team uses Artifacts" defines as anything Claude makes for you: a document, a dashboard, a prototype, or a small interactive tool. Making one takes two steps. First, he asks Claude for an artifact and describes what he wants to see, for example a timeline of the unit's main events. Second, once the first version arrives, he asks for changes in plain language. If the dates are crowded or an event is missing, he says so in an ordinary sentence. His first description therefore doesn't have to cover every detail, because he can request revisions after seeing the result.